**Q: Our tunnel's page in claude.ai says "Beta token". Does that matter if I want to run this MCP tunnel on a second host for Claude Enterprise?**

Yes. That label identifies a research preview tunnel. Any one of three signs on the tunnel's page in claude.ai marks it as such:

- a **Beta** badge
- **Beta token**
- no **Connect tokens** section

For a research preview tunnel, read the "Upgrading from research preview" guidance first, before you set the tunnel up on several clusters or hosts. The steps for adding a Docker Compose host include storing a connect token that an Owner (Owner or Primary Owner) provides for that host.